An archive-digitization startup wants one top-tier model to plan a job and hand the pieces to cheaper models, and its developer is about to write the dispatch code by hand.

Claude Managed Agents offers this as multiagent orchestration. You configure an orchestrator agent and the subagents it can call, and each one gets its own model. The orchestrator plans, dispatches and synthesizes while the subagents do the bulk work.

Check the fit before building. In Anthropic's measurements, delegation came out ahead in only two situations. One was work larger than one context window, measured on an internal defect-search benchmark. The other was routine work with a long cost tail, where some tasks cost far more than the typical one, measured on an easy slice of BrowseComp on earlier models. A collection too big for one context resembles the first situation.